`subagents.inline_agents` and `workflows.inline_agents` are the two switches to disable when a Claude Managed Agents roster (beta) exists to pin cheaper workers or narrow tool sets. The first keeps the coordinator, the delegating agent, to the agents you listed rather than ones it defines itself. The second matters when dynamic workflows are on, and it is paired with `workflows.predefined_agents` naming the same workers. In Python, with `worker` as an existing agent:

```python
multiagent={
    "type": "multiagent_20261001",
    "subagents": {"type": "enabled", "predefined_agents": [worker.id],
                  "inline_agents": {"type": "disabled"}},
    "workflows": {"type": "enabled", "predefined_agents": [worker.id],
                  "inline_agents": {"type": "disabled"}},
}
```